# Troubleshooting: Entra ID sign-in fails in Claude Desktop on 3P with Microsoft Foundry

The fixes below are made on the Entra ID app registration that Claude Desktop signs users in against. Open it under **App registrations** in the Microsoft Entra admin center at `https://entra.microsoft.com`.

| Symptom | Cause | Fix |
| - | - | - |
| `AADSTS650057` | The registration lacks the `user_impersonation` permission. | Add it under **API permissions**. |
| `AADSTS65001` | No administrator or user has consented to `user_impersonation`. | Select **Grant admin consent** on the **API permissions** page. If the tenant allows user consent, the user can accept the consent prompt instead. |
| `AADSTS50011` shown in the browser, browser flow | The redirect URI is absent or does not match. | Add `http://127.0.0.1/callback` under **Authentication > Mobile and desktop applications**. |
| `AADSTS7000218` in the application logs, after the browser shows the confirmation page | The redirect URI sits under the **Web** platform. | Move it under **Mobile and desktop applications**. |

## A failure at the token step

Verify that the **Azure Cognitive Services** permission is both granted and consented on the registration. If `inferenceFoundryAuthFlow` selects the device-code flow, check as well that **Allow public client flows** is enabled.

## Two details that are easy to miss

The redirect URI must contain the literal address `127.0.0.1`, so do not register it with `localhost`.

The `AADSTS50011` and `AADSTS7000218` rows above are not the guidance for the broker flow. When those codes, `AADSTS900971`, or a message that the OS identity broker is unavailable appear with broker sign-in, use the troubleshooting guidance for the OS identity broker.